**The WinForms option in the Zoom plugin's UI Integration Guide**

The WinForms option in the UI Integration Guide for Zoom Video SDK Windows, part of the Zoom plugin in the anthropics/knowledge-work-plugins repository, is a three-layer design. On top sits the C# WinForms app, represented by `MainForm.cs`. A C++/CLI wrapper named `ZoomSDKManager` occupies the middle, and the native C++ SDK, `videosdk.dll`, is at the bottom. Calls travel down through the wrapper and results travel back up through it. The guide marks this bridge as required, since the Zoom Video SDK is native C++.